A Windows developer is getting a new PC and wants her coding conversations and nightly automated jobs to follow her. Most of her repositories are local, but one lives on the team's shared `Z:` drive.

An export from Claude Desktop on third-party (3P), a zip file imported on the new device, moves Code sessions and Code scheduled tasks. The order matters: she must copy their folders to the new device and trust them before she imports. Files that she attached to Code sessions don't move, so she attaches them again afterward.

The shared drive is the exception. On Windows, Code sessions and Code scheduled tasks whose folder is on a mapped network drive don't move with an export. If she needs those, her administrator should copy her data instead. A Code scheduled task she turns on should first be turned off on the old PC, or it runs on both.